Long ago, a bike-rental company's support agent skipped steps, so its developer patched the prompt with stern reminders and a fixed procedure. On a newer Claude model, a question about opening hours now sets off several lookups and a long reply.

Those patches are the usual kind of stale prompt text: over-specific instruction added to compensate for an older model. Four forms are typical:

- "verify twice"
- "be maximally thorough"
- a mandatory step-by-step procedure
- a hand-rolled reasoning scratchpad, where the prompt tells the model to write out its reasoning

A newer Claude model follows such instructions to the letter. The result is extra tool rounds and extra writing, paid for with no gain in accuracy. In Anthropic's support-desk evaluation, removing "verify twice" cut the cost per ticket on Claude Opus 5. Running `/claude-api prompt-audit` in Claude Code reports text written for a different model.